Under **Sealed Safety Data storage**, a save error whose only failed check starts with "Another organization's External Storage" is one you can resolve yourself. Pick a new Amazon S3 bucket name, with a key and roles of its own, and start again with **Connect storage** in the Claude Console. Enterprise Frontier Safeguards (beta) workspaces can show the same sole failed check under the other setting, **Safety Case and Transcript storage**. There the step is different: contact your Anthropic account team.